**Q: If we buy Claude for Financial Services, the provider data comes bundled, right? I assumed we wouldn't need our own licenses.**

That assumption is mistaken. Access to the financial data provider connectors takes two things together. The first is Claude for Financial Services itself, which you can ask about through Anthropic's Sales team or the AWS Marketplace. The second is valid licenses to connect to the data providers you prefer. The connectors, built on Model Context Protocol (MCP), link Claude to providers such as Daloopa and S&P Global, but having the product alone does not satisfy the license requirement. A firm that wants to query S&P Global data through Claude needs both pieces in place.